**Q: I'm new to the Anthropic Terraform provider. How do I tell a deployment which agent to run? The example seems to write `agent` twice.**

The repetition is correct. In the `anthropic_beta_deployment` resource, the top-level `agent` argument is required, and it wraps a second, also required, object named `agent`. That inner object holds two attributes: `id`, a String with the agent's ID, and `version`, a Number giving the agent version to deploy.

```terraform
agent = { agent = { id = "agent_011CZkYpogX7uDKUyvBTophP" } }
```

A deployment is a configured instance of an agent that binds it to an environment, credentials, initial events and an optional schedule. The agent it points at must exist and must not be archived. The provider is public beta software, so breaking changes may require updates to this configuration.